`fallbacks` is a Claude request parameter that cannot be used on a client where the client-side fallback middleware is registered. That middleware, a beta SDK feature, retries refused requests on listed models, which duplicates what `fallbacks` does. Because of the overlap, the SDK raises an error and the request is never sent. Either drop `fallbacks` from the request, or issue the request from a client that has no middleware.